**Not embedding the same training tickets twice**

Converting training tickets into embedding vectors takes calls to VoyageAI, and that work need not be repeated on every run. The insurance ticket classifier in "Classification with Claude", a Claude Cookbook guide from May 19, 2024, skips it in two cases. Vectors and metadata already held in memory are kept as they are, and an existing `./data/vector_db.pkl` file is read from disk. Fresh embedding, followed by a save, happens only with empty memory and no file. This logic sits at the top of the Python method `VectorDB.load_data(data)`, on the guide's small vector store class:

```python
if self.embeddings and self.metadata:
    print("Vector database is already loaded. Skipping data loading.")
    return
if os.path.exists(self.db_path):  # "./data/vector_db.pkl"
    print("Loading vector database from disk.")
    self.load_db()
    return
```